**Q: If a lead is outside my area or too small, the speed-to-lead skill in Anthropic's Small Business plugin just skips it to save time, doesn't it?**

No. Those inquiries land in the Out of scope bucket, which covers the wrong service, a location outside the area, a job that is too small, or something the owner does not do, and the skill's instruction is "Still answer these." The reply should say plainly that it isn't a fit and, when possible, name someone who is. The skill's reasoning is that thirty seconds of honesty in a small market is worth more than the inquiry was, that owners get real referral flow back from this, and that the alternative is a public review complaining nobody replied.